**What does Notion's Eric Liu think people's role becomes once agents do the work?**

He sees people moving into review. Eric Liu, a product manager at Notion, closed a Q&A with Anthropic about Notion's use of Claude Managed Agents by posing it as a question: "how can humans become the reviewers of agentic work rather than directly the doers?" Agentic work here means work carried out by agents, such as the Claude agents that Notion customers create through the External Agents feature. Liu doesn't limit the idea to Notion. He said he thinks that paradigm "applies to a lot of AI."